The diagnostic report in Claude Desktop gained details of recent app crashes and errors for third-party (3P) deployments in v18.19841.1 (2026-12-01). The same release changed devices that block essential telemetry: they began to log app crashes and some errors on the device without sending them. Those devices also keep crash dumps on disk until the dumps are logged, and a crash dump can hold conversation text.